After an app runs a tool that Claude Opus 5.5 requested, it returns the output in a user message with a `tool_result` block. Just ahead of that message goes Claude's earlier response as the assistant turn, with nothing stripped out. Thinking blocks stay in, even though the text shown to the user was only a summary, because the block gives Claude its full note on the next request. This rule covers progress updates, the notes between tool calls that the beta Messages API setting `thinking.display` value `"updates"` reveals.